Samir administers his company's LLM gateway, a proxy between Claude Code and the model provider that developers reach by setting `ANTHROPIC_BASE_URL`. After the team updates Claude Code, every model fails with "There's an issue with the selected model", although the model names haven't changed.

When every model fails behind a gateway, the thing to check is tool search, a Claude Code feature with its own request fields. By default, Claude Code sends `defer_loading` tool fields and `tool_reference` blocks, along with the `anthropic-beta` header that enables them. Samir needs to verify that both his gateway and its upstream, the service it forwards requests to, accept those fields.

The version history fits the timing. Before v2.1.304, tool search was off behind a gateway unless someone turned it on with `ENABLE_TOOL_SEARCH`, so his gateway may never have received these fields earlier.